To stay under a ceiling of 20, the team behind a city-building game's advisor merged unrelated actions into oversized tools and trimmed optional parameters. The game has 95 distinct actions, from zoning land to setting bus routes, and the team wants each as its own schema-enforced tool.

Claude Opus 5.6 makes room for that. A strict tool is a custom tool with `strict: true`, and a request to Claude Opus 5.6 can include 256 of them, where Claude 5.5 and earlier models allow 20. The limits on optional and union-type parameters don't apply either, so the trimmed parameters can return.

The other JSON Schema limitations still hold. Each tool's `input_schema` has to fit them; for example, every object must set `additionalProperties: false`. Most nonstandard keywords return a 400 error. Because changing tool schemas counts as an edit to a conversation, new conversations are the better place to roll this out.